**Deciding whether to trust a Claude Code manifest**

After `gpg --with-fingerprint --verify manifest.json.sig manifest.json` runs, two conditions must hold. The output has to be free of `BAD signature`, and its closing `Primary key fingerprint` line has to equal `31DD DE24 DDFA B679 F42D 7BD2 BAA9 29FF 1A7E CACE`, the fingerprint of Anthropic's key. If either fails, don't use the manifest. Seeing `WARNING: This key is not certified with a trusted signature!` is normal for a newly imported key. A valid result is reported as `Good signature from "Anthropic Claude Code Release Signing <security@anthropic.com>"`.